# Worked example: Claude Code skills in a worktree session

Priya runs Claude Code v2.1.277 in a terminal. She created a linked git worktree, a second checkout of her repository, with `git worktree add`, and starts Claude Code at its root. Skills are folders with a `SKILL.md` file of instructions, and four sets of them matter to her.

**Root project skills.** In a worktree made with `git worktree add` or `--worktree`, Claude Code looks through parent directories only as far as the worktree root. Her checkout has no `.claude/skills` directory at its root, so from v2.1.277 onward Claude Code uses the main checkout's project skills instead, and she gets them.

**A nested skill.** The branch includes `apps/web/.claude/skills/deploy/SKILL.md`. A session started in or below `apps/web` would load it, but hers began above. It is absent from the `/` menu and can't be invoked by name yet. With the sandbox off throughout, it loads when Claude first reads or edits a file in `apps/web/` and stays for the session. Running `/add-dir apps/web`, which needs v2.1.257 or later, loads it sooner.

**Skills outside the project.** She keeps more skills under `~/shared-tools/.claude/skills/<skill-name>/SKILL.md` and passes that directory at launch:

```bash
claude --add-dir ~/shared-tools
```

Those skills load for that session.

**A submodule's skills.** Claude Code reports `that repository isn't trusted yet`. The message means that it skipped skills in another git repository, here her submodule; a clone inside the project would trigger it too. She trusts the submodule separately from the project to use them.